**The first person to message our Claude-powered app always waits longer than everyone after them. Is there some way to get our big system prompt loaded ahead of time?**

Cache pre-warming is the feature for this. It is part of prompt caching on the Claude API, and it lets you load your system prompt or tool definitions into the prompt cache before a user triggers a real request.

If your first user's request misses the cache, it carries a latency penalty. Pre-warming can reduce that penalty on the first interaction, lowering time-to-first-token (TTFT) for latency-sensitive applications. You do it by sending a Messages API request with `max_tokens: 0` and a `cache_control` breakpoint on the content that real requests will share.